**Q: On Google Cloud I kept the workspace in my base URL and tacked on the Safety Cases path. Is that the right way to build the address?**

No, drop the workspace. For the beta Safety Cases API on Claude Models on Google Cloud (Anthropic managed), start from the base URL without the workspace and append the API's path, such as:

```
/v1/compliance/review/cases
```

To read a single case, the request is `GET /v1/compliance/review/cases/{case_id}`. Authenticate with your Google Cloud credentials rather than Claude API credentials, and include the `anthropic-version` header on each request. The caller also needs the IAM permissions for Safety Cases, which `roles/claude.admin` includes.